**Q: The eval tutorials I've seen use about three test questions. How big do real datasets get, and do I really have to type every record myself?**

Three questions is a teaching size. An eval dataset is the set of sample inputs used to test a prompt, and in real-world prompt evaluations for Claude it might hold tens, hundreds, or even thousands of records. You don't have to write them all yourself. There are two ways to build the dataset: assemble it by hand, or use Claude to generate the records for you. In both cases the records should represent the kinds of questions or requests the prompt will face in production, because each one is merged into the prompt template, sent to Claude, and scored.